**Q: I assumed `agent-sdk-verifier-ts` and `agent-sdk-verifier-py` only confirm that the SDK package got installed. Is that all they do?**

No, their scope is wider. These two verifier agents are launched by the `/new-sdk-app` command of the Agent SDK Development Plugin (`agent-sdk-dev`, in the `anthropics/claude-plugins-official` repository), the first for TypeScript projects and the second for Python projects. According to that command, the verifier checks four things in a Claude Agent SDK application: SDK usage, configuration, functionality, and adherence to official documentation.

The agent produces a verification report. The `/new-sdk-app` command then tells Claude to review that report and address any issues it raises, so launching the verifier is not the last step of verification.